**I want to start using PR Steward on my team's repos. Is it just a per-repo toggle, and can any member flip it?**

No on both counts. PR Steward, Claude's feature that pushes commits to pull requests to address review feedback, is switched on at two levels: first for your Claude organization as a whole, and then separately for every repository where you want it. To do this setup you must hold either an Owner role in the Claude organization or the Claude Ship Admin permission. If you have neither, find someone in your organization who does and ask them to turn it on for the organization and then for each of your repositories.